The overnight playlist rules of a community radio station are text files that Claude maintains. Any failed file operation currently raises an exception that ends the conversation loop, and the developer is sketching a separate reply format for each kind of failure.

One format covers them all. Claude's text editor tool (`str_replace_based_edit_tool`) is executed by the application, which reports every failed call in a message with `"role": "user"`. Its `content` holds a block of `"type": "tool_result"` with three more fields: the `tool_use_id` of the call that failed, the error text in `content`, and `"is_error": true`.

```json
{
  "role": "user",
  "content": [
    {
      "type": "tool_result",
      "tool_use_id": "toolu_01A09q90qw90lq917835lq9",
      "content": "Error: Permission denied. Cannot write to file.",
      "is_error": true
    }
  ]
}
```

For a missing file, an ambiguous replacement or an unmatched one, the shape stays the same. Only the ID and the error text change.